**Starting an SSH remote session**

An SSH remote session in Claude Desktop on third-party (3P), version 1.40609.0 or later, starts from the environment picker in Code. On a device that has received the new configuration allowing SSH hosts, the user first quits Claude Desktop and reopens it. The user then opens the picker and either selects an SSH host or adds a new one, which takes three inputs: the host's address, its port and an identity file. The session's Claude Code engine runs on that host while its interface stays on the device.